**Continue automatically at usage limit** is the row in Claude Code's `/config` menu for the `autoContinueAtUsageLimit` setting, which controls whether a session waits and resumes its task after a claude.ai usage limit resets. Changing the row writes the key to your user settings file, `~/.claude/settings.json`. The row is hidden for as long as managed settings or the `--settings` flag set the key. The setting requires Claude Code v2.1.234 or later.